**Breaking out of the execution loop early**

A loop that runs Claude's browser calls in order might exit at the first failure and send back only the results gathered so far. The next request to the Claude API then fails with `invalid_request_error`, since some calls to `browser_toolset_20260801` members sit in the conversation without replies. The loop can stop performing actions, but it has to keep producing answers. For the browser use tool, each member `tool_use` from an earlier turn requires its matching `tool_result`, whether or not the executor ran the action.